Web fetch pricing on the Claude API has a single component: standard token costs. The tool, which retrieves full content from webpages and PDF documents, adds no charge of its own. Fetched content that becomes part of the conversation context is billed as tokens in the usual way, so the cost of using web fetch follows the amount of content that enters the context.